**Don't I have to wait until Claude finishes its turn before changing permissions in Claude Code? Last time I tried, the command just sat in a queue.**

You saw the behavior of versions before v2.1.234, in which Claude Code queued the `/permissions` command until the turn finished. From v2.1.234 you can open the `/permissions` dialog while Claude is working. When you add or remove a rule there, Claude Code applies the change starting with Claude's next tool call in the same turn. For example, if you add a deny rule such as `Bash(rm *)` in the middle of a long task, matching commands are blocked from the next tool call onward.